**Why long Claude Code sessions get expensive**

Late in a long Claude Code session, even a one-line question uses many tokens and takes up context space. The reason is that the new prompt never travels alone. It goes out together with project context (the `CLAUDE.md` file plus files Claude has read) and with every earlier message in the session. That last component, the conversation so far, is the fastest growing of the three, and it carries each file read and each diff produced into all subsequent turns.